**I fixed the git proxy problem. What's needed to get the failed sessions going again?**

There are two steps, in order. Begin by restarting the Claude Code self-hosted runners that failed those sessions. After that, each session needs a nudge from a person, in either of two ways: the session's creator sends a message in it, or an Owner selects **Retry**. This is the recovery routine for sessions that failed to start on runners launched with `--use-anthropic-git-proxy`, the flag that has Anthropic serve git for the runner's sessions. It comes after you've dealt with the underlying cause, such as a creator's missing GitHub connection on claude.ai. Self-hosted environments are in public beta on Team and Enterprise plans.